**Q: Third-party HTML running inside my chat host. Can't it grab cookies?**

No. MCP Apps, the interactive HTML interfaces that Model Context Protocol (MCP) servers return for display in a conversation, run in a sandboxed iframe, which is an embedded frame with restricted access to the page around it. The host controls that iframe. An app inside it can't access the parent page, can't steal cookies and can't escape its container. These guarantees are the reason a host can safely render third-party apps without having to trust the server's author completely.